A general counsel is deciding whether her new product lawyer should set up a legal tool in a couple of minutes or block out a quarter of an hour. For the product-legal plugin in Anthropic's claude-for-legal repository, the cold-start interview spells out what each choice yields.

The 2-minute quick setup captures the user's role, the review framework level (formal gate vs. advisory) and the product/practice context (consumer, enterprise or both). Everything else gets sensible defaults.

The 15-minute full setup adds five things: the risk calibration table, which records what blocks vs. what ships at the company; the escalation matrix; the review framework categories; the house memo format; and the launch tracker integration.

If she wants the company's own record of blockers and its memo format captured from the start, the full setup is the one that collects them. A quick setup can be upgraded at any time.